To hand a user a finished skill they can install, Claude turns the skill's folder into a `.skill` file and points the user to where that file was written. The command takes the folder path as its argument:

```bash
python -m scripts.package_skill <path/to/skill-folder>
```

One condition governs this: it happens only when Claude has the `present_files` tool, and otherwise it is left out. The skill-creator skill in anthropics/claude-plugins-official gives this step the heading "Package and Present".